**Import as my own**, the choice for a zip file you exported yourself from Claude Desktop on Claude for Government, brings your conversations to the new computer with their files and Claude's memory. Skills you saved, plugins you uploaded, and scheduled tasks come along too if your organization allows them, and they arrive turned off. Some data stays behind, such as sign-ins, connectors, and folders you added to a project or task.